A handler that rejects every Claude Managed Agents webhook despite having the right secret may be verifying a rebuilt body. Going through Express `.json()` or Flask `.get_json()` and serializing the result again changes the bytes, and the MAC, the message authentication code used for signing, no longer matches. The fix in a Python Flask route is to read the body raw before calling the beta SDK method:

```python
raw_body = request.get_data(as_text=True)
event = client.beta.webhooks.unwrap(raw_body, headers=dict(request.headers))
```